**Q: Sorting by connector name is the default, so spelling it out should be harmless. Why does my per-user connector query fail with 400 when I add it?**

Sending it explicitly is rejected in that combination. On the Claude API's `GET /v1/organizations/analytics/connectors` endpoint, sending `order_by=connector_name`, or sending `order` without `order_by`, returns 400 if the request also has `group_by[]` or a filter on `product`, `rbac_group_id` or `user_id`.

This request fails:

```
GET /v1/organizations/analytics/connectors?date=2026-06-01&group_by[]=user_id&order_by=connector_name
```

Drop both sort parameters to avoid the conflict:

```
GET /v1/organizations/analytics/connectors?date=2026-06-01&group_by[]=user_id
```

A filter on `connector_name` is not among the ones that trigger this error. The endpoint serves organizations on a Claude Enterprise plan and needs an API key with the `read:analytics` scope.